**Repositioning line keys on a Zoom Phone device**

Line key positions on a Zoom Phone device are updated in a batch with one PATCH request:

```
PATCH /phone/devices/{deviceId}/line_keys
```

The operation ID for this change is `batchUpdateDeviceLineKeySetting`. A client can read the device's line keys information by sending GET to the same URL, which is `listDeviceLineKeySetting`. These are the only two operations in the Zoom Phone API's Device Line Keys tag.